**Does order matter if I put both cache lifetimes in one Claude Messages API call? I have a reference manual and some session notes.**

Yes. A request may combine 1-hour and 5-minute cache controls, but entries with the longer TTL (lifetime) must come before those with the shorter one. A 1-hour entry has to appear before any 5-minute entry. In Python, your system blocks could look like this:

```python
system = [
    {
        "type": "text",
        "text": "Reference manual...",
        "cache_control": {"type": "ephemeral", "ttl": "1h"},
    },
    {
        "type": "text",
        "text": "Session notes...",
        "cache_control": {"type": "ephemeral"},
    },
]
```

The block without `ttl` uses the 5-minute default. Marking the first block for 5 minutes and the second for an hour would break the ordering constraint.